**I'm new to this. If I link my personal Microsoft account, what can Claude actually look up for me?**

Three kinds of data become available through the Microsoft 365 connector with a personal account, which is offered on Free, Pro, Max, and Ultra plans. In OneDrive, Claude analyzes your files without you uploading them, consolidates information from different locations, and looks for trends across several documents. In Outlook email, it searches threads and conversations, reads message content and metadata, filters by date, sender, subject, and other criteria, and finds details in past correspondence. In Outlook Calendar, it reviews attendee information and content so you can prepare for meetings or catch up on missed ones, and it analyzes scheduling patterns.